Taking a Claude Code plugin agent from idea to documented component takes nine steps. Planning comes first: settle the purpose and triggering conditions, then pick a creation method, either AI-assisted or manual. Writing follows in four steps: create `agents/agent-name.md`, fill in the frontmatter with every required field, write the system prompt, and name and detail the trigger scenarios. The remaining three steps validate the file, test its triggering and document the agent. This sequence is the implementation workflow given by the agent-development skill in the plugin-dev toolkit.